# Worked example: promoting an MCP extension to Core

Suppose the maintainers of an illustrative Beta extension called `steering` decide that it belongs in the core Model Context Protocol (MCP). SEP-3392 (Extension Lifecycle, created 2026-09-25) allows the proposal to start from a Beta or a Stable extension. The feature will become core in one specific protocol revision, written R; here R is `2027-01-01`.

**The proposal.** Promotion takes a Standards Track SEP, which MUST cite the repository and location of the extension. The authors want the core version to work slightly differently. That is permitted, but the SEP MUST define each difference, so that every protocol revision has exactly one defined behavior.

**The SEP reaches Final.** The text lands in the core draft. `steering` is still Beta, and it keeps that stage until `2027-01-01` is released as Current.

**R is released as Current.** The extension moves to `specification/archived/<name>`, with a notice at the top pointing to the core specification section and to the SEP. From now on, any change is a core specification change. The archived copy holds the extension's final revision.

**Requests after the release.**

| Declared revision | What applies |
| - | - |
| `2027-01-01` or later | Core behavior, whether or not the extension identifier is advertised. The server need not advertise the extension or respond with it. |
| Earlier, such as `2026-07-28` | The extension as its final revision defines it. |

A client that still handles `2026-07-28` SHOULD go on advertising the identifier, which lets a server without `2027-01-01` support fall back to the extension. A peer drops the advertisement once it supports nothing earlier than R. No separate sunset period applies.